**How the Anthropic SDK for Ruby is built**

The Anthropic SDK for Ruby, published as the `anthropic` gem from the repository anthropics/anthropic-sdk-ruby, is the official Ruby SDK for the Claude API. It has two layers. Much of the code is produced by code generation from the OpenAPI spec. On top of that sit hand-written parts: helpers under `lib/anthropic/helpers/**` (streaming, tools, input schemas and platform clients), together with credentials, middleware and examples.

The generated layer is open to contributors. The repository's contributor guide, CLAUDE.md, states that generated files are safe to edit, because new generator output is git-merged with custom changes and does not overwrite them. When a hand edit and fresh output touch the same code, the result is an ordinary merge conflict.

Being allowed to edit a generated file does not make it the first choice. The guide asks contributors to fix problems upstream wherever they can before writing custom code, and it names two upstream locations. The OpenAPI spec is the place for a missing parameter, an out-of-date doc string, or a response that the SDK's models cannot represent, such as one involving a missing required field, an unknown enum member or a nullability mismatch. The generator is the place for broken generated infrastructure in `lib/anthropic/internal/**`, which covers transport, retries, SSE and multipart handling, and coercion.

The code also has to load on more runtimes than CI exercises. The gem supports Ruby 3.2+, and users run it on Ruby 4 (Prism) and JRuby as well, neither of which CI covers. Both have broken before on load-time edge cases, namely bytecode precompilation of unusual syntax and constant resolution during `require`. For that reason the guide says to "keep load-time code boring" and to take reports from those runtimes seriously.